**Six methods, five methods, three methods**

The number of available operations shrinks at each level of memory in Claude Managed Agents (beta). A store can be created, retrieved, updated, listed, deleted or archived. An individual memory supports five of those six, lacking archive. A memory version can be listed, retrieved or redacted, but not deleted or archived. Python reaches the levels as `memory_stores`, `memory_stores.memories` and `memory_stores.memory_versions`; Go uses the names below.

```go
// Go
client.Beta.MemoryStores.Archive
client.Beta.MemoryStores.Memories.Update
client.Beta.MemoryStores.MemoryVersions.Redact
```